**`/extra-usage` and `@`-file autocomplete over Remote Control**

Remote Control clients, the mobile and web clients for Claude Code, gained two abilities in Claude Code 2.1.113 (April 17, 2026). The `/extra-usage` slash command began working from those clients. They also became able to query `@`-file autocomplete suggestions, the file suggestions offered for an `@` mention.